**Q: My family won't sit through a spreadsheet. Claude built me one comparing five trip options, and now I need something I can show everyone at dinner. Ideas?**

Ask for slides. The Claude app can turn the data from a comparison spreadsheet into a PowerPoint presentation for group decision-making. One slide per destination, with key stats, images and pros and cons, suits a family vote. Continue the conversation with a prompt like this:

> Create a PowerPoint presentation from this analysis—one slide per destination with key stats, images, and pros/cons. Make it visual and compelling since I'll be presenting to my family to decide together.